**Code review question: our Compliance API poller sets `created_at.lt` to the current time. No errors in the logs so far. Approve?**

Don't approve it. Clean logs prove nothing here, because the failure is silent. In window polling of Anthropic's Activity Feed, an upper bound too close to the present drops late-indexed activities, and the loss is permanent: once `created_at.gte`, the lower bound, advances past them, no later window can recover them.

Ask for `created_at.lt` to be at least 1 minute in the past. Activities become queryable within 1 minute of occurring, and that figure is the documented indexing lag, not a soft recommendation. Security posture activities can take longer than 1 minute to become queryable, so the one-minute margin may not cover them.